Hands-free mode is the default way of talking in Claude's voice mode, the feature for spoken conversations with Claude on Claude Mobile, Claude Desktop, and the web. In it, Claude listens continuously and answers at natural pauses. The mode performs best when only one voice is detectable, so a quiet space is the right place to begin. When the surroundings are noisy or crowded, switch to push-to-talk mode, where you hold a button while speaking and let go when finished.